A mobile app developer is deep in a debugging session with Claude Code and wants to try another model on a stubborn crash. Until now he has quit the session and launched a new one whenever he wanted a different model.

Claude Code lets him change models without leaving. During the session, he types:

```
/model
```

A menu opens, he chooses a model from it, and the change takes effect immediately. One thing to expect in that menu: on the Pro, Max, and Ultra plans, Claude Sonnet 4.6 has not appeared in the Claude Code model list since December 17, 2026, and Anthropic recommends Claude Sonnet 5.5 in its place. Team and Enterprise plans were not affected by that removal.